**`httpx2` at a glance**

`httpx2` is the package on which the `anthropic` Python SDK 1.x depends for HTTP. Pydantic publishes it, its version line is 2.x, its repository is `github.com/pydantic/httpx2`, and it is the maintained fork of `httpx` from that library's original author. Because reviewers and supply-chain scanners flag unfamiliar package names as possible typosquats, a change that introduces `httpx2` to a project should include a one-line note with these details.